**Confused about which events cover what. If I subscribe to webhooks for my scheduled agent, will one kind tell me everything?**

Three kinds of events divide the job in Claude Managed Agents (beta). Deployment run events are webhooks that report the outcome of each scheduled run. Deployment events are webhooks for lifecycle changes to the scheduled deployment itself. Session events cover the lifecycle of the session a run started, and you can follow those on the event stream or through webhooks.

A `deployment_run` webhook event carries the run ID in `data.id`. Put that value in the path to retrieve the single run:

```
GET /v1/deployment_runs/{deployment_run_id}
```

A successful run contains the `session_id`, which identifies the session whose events you track next.